**If I give Anthropic an OAuth client secret for my tunneled server, does the tunnel encrypt it on the way?**

Using MCP tunnels on Claude Enterprise. I'd like to know who could see it.

**Answer:** The tunnel doesn't cover that trip. Its TLS session protects only the hop from Anthropic to your proxy. Anything you send to Anthropic travels through Anthropic's content delivery network (CDN), and the CDN can read a credential sent that way, such as an OAuth client secret or a token for your MCP server. The same holds for tool data: arguments and results pass through the CDN between a member's app and Anthropic, like any other Claude request or response, and the CDN can read them there.